**Is Path prefixes something I can always skip on a Claude Tag custom connector? And on one connector the field didn't even show up.**

You can usually skip it, with one exception. **Path prefixes** restricts the credential to specific URL paths under the host you entered in **Allowed websites**. It is marked optional, but it's required when the host is `api.atlassian.com`.

As for the missing field, check whether that connector used the **MCP Connector** credential type. With that type, Claude Tag displays **Path prefixes** only when the provider you pick doesn't fix its own hosts and paths. A provider that sets those itself leaves the field hidden.